**The name on a new Claude Academy completion badge**

A Claude Academy completion badge is issued automatically when the learner passes the course's final required quiz, and it carries the name from their Claude account. Sometimes Academy can't pre-fill that name. The badge may then be absent from the Your learning page until the learner opens the course, claims the badge and types a name. Nothing is lost in the meantime, because Academy stores the quiz passes.